Developers on Google Cloud have two routes to choose from, since Claude Models on Google Cloud comes in an Anthropic managed form and a Google managed form. Those on AWS also have two: Claude Platform on AWS, and Amazon Bedrock by way of `bedrock-runtime`. Microsoft Foundry and the Claude API itself bring the count to six. All six of these platforms offer Claude Fable 5.2.